# Troubleshooting: members' messages are refused in Claude for Government

**Symptom:** Members of a Claude for Government organization try to send messages to Claude, and the messages do not go through.

**Where to look:** As organization owner, go to **Settings > Readiness** in the organization admin portal and see whether any of the three checks below is unfinished. A seat tier is what a member is assigned in order to use Claude; it allows certain models and carries usage limits.

**Cause 1: "Add credits" is unfinished.** The billing account that your organization draws from needs credits. Every message from a user on a self-managed tier is refused until the account has them. You cannot fix this yourself, because only Anthropic can add credits.

**Cause 2: "Raise the organization's spend cap" is unfinished.** A tenant administrator placed a spend cap on your organization, and the cap is too low to cover a request. Requests from users on a self-managed tier are all refused until the cap is raised or cleared. Only a tenant administrator is able to change caps.

**Cause 3: "Assign a model to your seat tier" is unfinished.** None of the organization's seat tiers combines a usable model with usage limits high enough for a single request. This blocks everyone from sending messages, whatever the state of credits or seats. Go to the Seat tiers page and add a model or raise the tier's limits. If the tier is one you can't edit, Anthropic clears the check.